A product manager is planning a launch in a Slack group DM with a designer, a writer and Claude. The brief sits in a Drive folder that she has connected on her own claude.ai account, and she has been pasting paragraphs into the chat by hand.

Claude Tag, which is Claude working in Slack, can use her personal connector instead. In a group DM it normally acts with its own service accounts and the connections an admin set, but it can also use the connectors on her claude.ai account under two conditions: the task is one she asked for, and she allows it. Claude asks before it starts.

This follows the way personal connectors work in a channel. That part of the work runs with her permissions and is recorded under her name. Requests from the designer or the writer don't run with her connectors.